# Timeline: the judge harness from feasibility gate to Step 6

In the Claude Code Migration Kit (anthropics/code-migration-kit-with-claude-code), the judge is the harness that evaluates original and ported code on equal terms. Its life runs across the whole migration.

**Feasibility gate.** The gate signs off "migrate" and a Model plan. Call #3 of the feasibility report yields a test census showing which tests hit the public surface and which import internals. The verdict and the census are the prerequisites for `prompts/00b-judge-setup.md`.

**The branch.** When call #3 found too few public-surface tests to judge parity, which the prompt describes as the common case, 00b runs next. A suite that already exercises the public surface, or already lives in a third language, makes the prompt unnecessary and goes on to Step 6 as the judge.

**Preparing 00b.** The user fills in `[target language]` and `[reviewer model]`, the latter from the Model plan.

**During 00b.** The adversarial reviewers who check the rewritten tests run on that reviewer model. Letting them inherit the session default is a deviation and has to be logged.

**End of 00b.** Claude stops to present the harness, the portable and internal-bound test counts, the reviewer findings, the clean pass on the original code and every caught mutation. One timestamped line is appended to `migration/cost-log.tsv`. If the file is absent, it is created with this header, where `\t` stands for a tab:

```
step\ttimestamp\twall_clock_min\ttokens\tsubagents\tmodel
```

Rows carry no `key=` prefixes, and `unknown` fills in for unavailable values.

**Step 1.** Nothing here starts until the user signs off that the judge is real.

**Through Step 6.** The harness stays under version control and keeps running until the end, because it is the artifact that Step 6 runs to call the migration done.